When Anthropic has verified the identity of a plugin's developer, the Claude marketplace shows the developer tier Verified on that plugin's listing. The tier, as the marketplace describes it, concerns who the developer is. One plugin that holds it is made by Markifact for creating, managing and reporting on Facebook and Instagram ads in Claude, under the name Meta Ads by Markifact.